**Two wordings for one blocked connection**

An IT administrator at a game studio gets two tickets. One artist saw a card titled "Your organization doesn't allow this SSH connection". A programmer ran the connection test and saw "Your organization's settings don't allow this connection". The administrator wonders whether these are separate problems.

They are the same error in Claude Desktop SSH remote sessions. The first wording is the error card's title. The second is how the connection test and the "Couldn't connect to" card report it.

The cause lies in `sshHostAllowlist`, the setting that lists the SSH hosts a device may connect to. On the affected device, that setting is unset, is empty, or has no entry for the host or for one of its jump hosts. The card's details say which case applies, so the administrator reads them before editing the allowlist.